# Building a durable call ledger for a Managed Agents client in Python

A client for a Claude Managed Agents session with async tools answers custom tool calls while the agent goes on working. An in-memory set of handled event IDs stops a call from starting twice across a stream reconnect. It is empty after a process restart, however, and the session's history includes calls that were already answered. A ledger, meaning your own stored record of calls, fills that gap.

**On reconnect,** search the event history for waiting calls. The latest idle is not a full list, because a call can wait on you while the session is `running`.

**Before starting a call,** look it up in the ledger. For a recorded call, send its result once you have it. If the work was lost, report that the outcome is unknown:

```python
client.beta.sessions.events.send(session.id, events=[{
    "type": "user.custom_tool_result",
    "custom_tool_use_id": call.id,
    "content": [{"type": "text", "text": "Client restarted; the outcome is unknown."}],
    "is_error": True,
}])
```

**Expect results you didn't write.** When the server closes a call before you answer, it writes an error result, which for a custom tool is a `user.custom_tool_result`, and it ignores whatever you send later. Your running code isn't stopped, so check for a result ahead of each irreversible step. A self-hosted worker can still execute a closed call, so the close alone doesn't prevent the action there.

**Store approvals separately from results.** One of the agent's scripts can send a custom tool's result if its calls can use a credential that the API accepts for that purpose. A result therefore doesn't show that anyone approved. One that precedes yours has another author, and the call ID doesn't identify who wrote a later one.